**Daily artifact creation by type and sharing status**

To see how much artifact creation took place on a particular day, the beta organization Analytics API of the Claude API divides the activity along two keys. One key is `artifact_type`, and the other is `is_shared`, which separates shared artifacts from private ones. The activity for each combination of those two keys on that day is reported in an object named `BetaAnalyticsArtifactActivity`.

```
(artifact_type, is_shared)
```